**Does moving to a managed harness force a model change?**

Months of prompt tuning went into a sheet-music cataloguing tool built around `claude-sonnet-4-6`. Its developer wants to stop maintaining his own agent loop, but he fears the switch would mean retuning everything for a newer model generation.

Claude Managed Agents, the beta pre-built agent harness, supports `claude-sonnet-4-6`, so he can name it as the model when he creates his agent (the definition that holds model, system prompt and tools).

The supported version 4.x models are:

- Opus: `claude-opus-4-8`, `claude-opus-4-7`, `claude-opus-4-6`, `claude-opus-4-5-20251101`
- Sonnet: `claude-sonnet-4-6`
- Haiku: `claude-haiku-4-5-20251001`

Managed Agents also supports `claude-mythos-preview`. Two of these IDs end in a date, `claude-opus-4-5-20251101` and `claude-haiku-4-5-20251001`, while the others do not.